**I figured `subagents` would go straight under `multiagent` on my Managed Agents agent in Terraform. Is there another level?**

Yes, one more. In the Anthropic Terraform provider, an agent's `multiagent` argument takes an object with a single key, and that key is a dated type name. The settings `subagents`, `workflows`, and `advisor` belong inside the `multiagent_20261001` object:

```hcl
multiagent = {
  multiagent_20261001 = {
    subagents = {
      enabled = {
        predefined_agents = [{ self = {} }]
      }
    }
  }
}
```

The `{ self = {} }` entry in this example lets the agent delegate to copies of itself. An agent configured with the `multiagent_20261001` type can pass work to subagents, start workflow runs, and consult an advisor model. The `anthropic_beta_agent` resource calls a beta API.